# Briefing for reviewers of a Zoom RTMS client

**Background.** The Zoom Plugin is a partner-built Claude plugin for planning, building and debugging Zoom integrations, published in Anthropic's knowledge-work-plugins repository. Among its files, `skills/rtms/references/connection.md` sets out the WebSocket connection protocol for Zoom RTMS. Three of its points lend themselves to a code review.

**The signature.** Check the string, the key and the encoding. The string is `${clientId},${idValue},${streamId}`, three comma-separated values in which `idValue` is the meeting or session identifier taken from the webhook. The key is the client secret, the algorithm is HMAC-SHA256 and the output is hex. In Node.js the call reads:

```javascript
crypto.createHmac('sha256', clientSecret).update(message).digest('hex')
```

**The transcript language.** Look at whether the transcript handshake sets `enable_lid`, the switch for Language Identification. The reference advises `enable_lid: false` if the meeting should remain in a known language, if language switching is unwanted, or if the team wants downstream transcript processing to be more predictable.

**Individual video.** Confirm that the design assumes one participant camera stream at a time. The expected code opens a video media socket with `data_opt = VIDEO_SINGLE_INDIVIDUAL_STREAM` and subscribes to the events `PARTICIPANT_VIDEO_ON` and `PARTICIPANT_VIDEO_OFF`. On receiving an event it selects a `user_id`, sends `VIDEO_SUBSCRIPTION_REQ` over the signaling socket and waits for `VIDEO_SUBSCRIPTION_RESP`. Code that sends requests for two participants and expects both cameras conflicts with the documented behavior, under which the most recent successful subscription replaces the previous participant's stream.